**Signed commits stop working in a Code session**

A release engineer asks Claude to make a signed commit in a Claude Desktop Code session on macOS, and the git command fails. His signing key is in his home folder, outside the project.

The cause is the administrator's `blockReadsOutsideWorkingDirectories` key (Claude Desktop 1.46388.1 or later, in sessions running Claude Code v2.1.257 or later). Sandboxed shell commands can still read his basic git configuration files, such as `~/.gitconfig`. Other home-folder files outside the working directories, meaning the session's folder plus any allowed roots, are hidden from them. The hidden files include `~/.ssh`, stored git credentials, included git configuration files, signing keys, and the target of a symlinked git configuration file.

Git operations that need those files fail in the session until he re-opens the paths in his own Claude Code settings, for example with `sandbox.filesystem.allowRead` for shell commands.